Pre-filling, as described in July 2024 for Claude 3-era models, meant writing part of Claude's response in advance and placing it as an assistant message in the messages list of a Claude API request. That partial text guided the response Claude gave. A separate control, the `max_tokens` parameter, limits the length of the output and is used to generate short responses.